A story-writing app's engineer has put one safety matter on hold because the flagged message behind it won't load. Her plan is to answer once the text becomes readable, however long that takes.

The deadline does not wait for that. A Safety Case must be responded to within its 7 days, including when the Safety Cases API can't deliver the flagged message. Other ways to investigate exist: if the workspace has a Case bucket, the message's Transcript may be there, at the location given by `transcripts[].object_key` in the Safety Case file. Without a Transcript, the app's own logs serve instead.

The engineer should switch to the Transcript or her logs while time remains, and respond to the Safety Case before its 7 days run out.